**Bringing an existing plugin under CI control**

A plugin already sits in a `manual` marketplace, and a team wants its pipeline to take over releases. Whether the plugin is pinned (fixed to a chosen served version) makes no difference. The team picks the version to serve, saves its ID, checks that version's content scan, and then pins, which is irreversible. A brand-new plugin needs two earlier steps: locating the marketplace and creating the plugin from the first build through `POST /v1/organizations/plugins`. Together these steps make up the one-time release-pipeline setup of the Claude Enterprise Plugins API.